A release manager tracks tickets in one app, specifications in another and code in a third, all from the same vendor. He wants Claude to look things up and make updates, and he asks what access it would work with.

The Atlassian plugin in the Claude Marketplace is the relevant connection. It searches, reads and updates Jira, Confluence, Bitbucket, Loom and other Atlassian apps. On access, the listing states that it does this "with your existing Atlassian permissions," so it works with the permissions he already has in Atlassian. Plugins are the marketplace's way of connecting apps, data and tools to Claude, and Atlassian is listed among the "Most popular" ones at claude.com/marketplace.